Claude Enterprise pricing stays usage-based under unified Claude, the experience that joins chat and Claude Cowork. What an organization spends depends on how its members use Claude. Agentic work, in which Claude runs code or works with files, can use more tokens than a quick chat, depending on the task. Spend may therefore change after the move, and admins should revisit the spend controls they set when chat and Cowork were separate.